**One cost baseline for two models**

A budget comparison drawn up for a move from Claude Opus 5 to Claude Fable 5.2 can use identical "before" rates for another Opus model. Reading a million tokens from the prompt cache costs $0.50 USD, sending a million input tokens costs $5 USD, and generating a million output tokens costs $25 USD. The other model on those rates is Claude Opus 4.8. Cache read pricing varies across models, so the $0.50 rate describes this pair and is not a platform-wide number.